`issuer_url` is the value you register on a federation issuer in Anthropic's Workload Identity Federation for the Claude API. For SPIFFE federation, the `iss` claim on each JWT-SVID (the workload's signed JSON Web Token) must equal it. In `discovery` mode, where Anthropic reads an OIDC discovery document, the value is the discovery endpoint's public URL. SPIRE Server sets the claim through `jwt_issuer`, so the configuration below pairs with an `issuer_url` of `https://oidc-discovery.prod.example.com`.

```text
server {
    jwt_issuer = "https://oidc-discovery.prod.example.com"
    # ...
}
```